Two chores land on the same engineer at a community-theater ticketing app: a one-off cleanup he can do from his laptop today, and a nightly job that must run with nobody present. Both change how automated jobs get access to Claude, and he wonders whether a single credential suits both.

The Workload Identity Federation (WIF) endpoints of the Claude Platform Admin API accept an `org:admin` OAuth token obtained in either of two ways. For the laptop, he signs in interactively from his terminal with the latest version of the `ant` CLI, and the token acts as him, a user. For the nightly job, he uses the workload path for CI and automation, where a federation rule yields a federated token that acts as a service account.

Their permissions differ. The federated token cannot perform every WIF management operation, so he should check each step before moving it into the job.